A product-tagging service for an online shop sends a brief set of instructions with each request. After the team moved to a different Claude model, the discount on those repeated instructions vanished, although no prompt code changed.

One thing to check is the minimum cacheable prefix. Prompt caching on the Claude API applies only when the prefix reaches a minimum length, and that minimum is set per model. A short prompt that cached on one model may be too short on another. The reverse happens too: a prompt that never cached before may qualify after a switch. Any model change therefore calls for a re-check of short prompts. The team can send one representative request twice, byte-identical, and look at `cache_read_input_tokens` in the second response's usage. A zero there shows that the prompt was not read from the cache.